Preserved thinking governs what happens to reasoning that a developer hands back to Claude. In the Messages API, an application continues a conversation by adding the whole earlier response to `messages`, including its thinking blocks, which hold Claude's reasoning. Preserved thinking is the set of checks that determines whether Claude can use those returned blocks. Changing the system prompt, the tools or earlier messages can make later thinking blocks invalid.